Anthropic's article on the key benefits of transitioning to agentic coding argues that hiring strategies change once AI agents such as Claude Code execute development tasks autonomously. Instead of searching for rare combinations of expertise, an organization can hire people with strong fundamentals and let agents bridge specialized knowledge gaps. The article adds that a team can then confidently tackle diverse projects without needing specialist developers for every technology stack.